Thirty-seven tools is the count that one Claude marketplace listing gives for a plugin aimed at visibility in AI search and local search. Those tools cover Google Business Profile monitoring, campaign management, competitor intelligence, geo-grid rank analysis, and AI visibility tracking. The plugin behind that figure is Local Falcon, which connects Claude to a user's Local Falcon account.